Custom model access and spend limits for members of a Claude for Government organization are available by creating the organization's own seat tier. A seat tier sets the models a member may use and the amount of use. Owners create these tiers, and look over the Anthropic-managed ones, on the Tiers page of the organization admin portal.